**`configs` entries: sent without a policy versus not sent**

`configs` entries are per-tool settings in a toolset, and Claude Managed Agents on Amazon Bedrock (beta) treats two cases differently when a toolset is sent:

- An entry that is included but has no policy is saved with the policy the toolset has in that request.
- An entry that is left out is dropped. Its tool then follows the toolset's settings, and that includes whether the tool is enabled.